A mobile developer has shrunk the iOS Simulator to a small view in the Code tab of Claude Desktop on macOS. It landed under the cards beside the chat, and dragging it does nothing. She wants it larger and in a different spot.

A minimized pane has two possible places. Inside the session details panel, which is that set of cards, it sits below the cards and can't be moved or resized. The alternative is to float it in a corner of the chat, and hiding the panel, for example with **Hide session rail** in the title bar, produces that result.

Once the pane floats, she hovers over it to reveal its header and drags the header to send the pane to another corner. For resizing, she drags the pane's corner nearest the center of the chat.